**Briefing: Cowork usage tags enter beta on third-party clouds**

On December 8, 2026, Anthropic's Claude changelog published an entry titled "Cowork usage tags are now in beta on third-party clouds." The entry is labeled Beta and is filed under the product Claude, the Desktop surface, and the "IT and admins" department.

**Who it covers.** The feature is for organizations that run Claude Desktop on a third-party cloud. Within those organizations, the intended audience is the admins and IT staff.

**What a usage tag is.** A usage tag is a label whose value people fill in on their Cowork projects. The example that Anthropic gives is client. With tags filled in, an admin can break usage down by tag. In the changelog's own summary: "Admins running Claude Desktop on a third-party cloud can now see usage by Cowork project tag, such as client, in beta."

**Where the data goes.** The tag values arrive at the organization's telemetry collector. After the tags have been defined with the `usageTags` key in the Claude Desktop configuration, the collector receives each Cowork project's tag values along with the usage of that project. That pairing of a project's values with its usage is what an admin works from when splitting usage by client or by another tag that the organization has defined.

**Status.** Usage tags were in beta as of the December 8, 2026 announcement.